Text, shapes, and images that appear in a Claude Design project are called layers. Some layers have other layers inside them. What holds a set of layers is an artboard, and artboards sit together on the canvas, which makes up the design as a whole. Someone looking for the name of the thing that holds a heading, a picture, and a few shapes in Claude Design is looking for the artboard.